**Finding which connector tools to block on a phone**

On a phone, a connector's tool list in Claude has no group that separates the interactive tools (the ones that display the service's app in a conversation) from the rest. For that reason, start on the web, where claude.ai shows an **Interactive tools** group, and write down the tool names listed there. Then open Claude for iOS or Android and go from **+** in the message box to **Connectors** to the connector itself. Match the names you noted against its tools and set each one to **Blocked**.